**The step between the MCP server and the authorization server**

Before an MCP client sends its first request to an authorization server, it needs an address to request and a checked document to base it on. The example discovery flow in version 2026-07-28 of the Model Context Protocol (MCP) specification places this work on the client, right after the MCP server has returned its protected resource metadata. The step is labeled "Validate RS metadata, build AS metadata URL", where RS means resource server (the MCP server) and AS means authorization server.